Questions about violence, threats or fear call for careful handling in a family law intake under Anthropic's legal-clinic plugin, and they link to the cross-area flags for issues that reach beyond one practice area. Around that safety item, the interview establishes the relationship and whether custody, support, divorce or protection is at stake, how old any children are and their present arrangement, which court orders already exist, and whether hearings are scheduled. Together these make up the default family list in `/legal-clinic:client-intake`, which applies when the clinic has not provided its own template.